# Two skills compared: `/claude-api` and dataviz in Claude Code 2.1.309

Claude Code 2.1.309 revised two skills that deal with different work. The `/claude-api` skill's changes concerned Managed Agents, tracing and documentation checks, while those of the bundled dataviz skill concerned text contrast in charts.

| | `/claude-api` skill | dataviz skill |
|---|---|---|
| New option | Offers API tracing alongside SDK tracing when asked to add OpenTelemetry | Accepts APCA as a text-contrast measure |
| Added care | Checks the live docs before saying a feature is unsupported | Keeps WCAG 2 ratios where AA conformance is required |
| Identifier to know | `multiagent_20261001` | `apca(text, background)` |

For `/claude-api`, the largest shift was in how it builds Managed Agents subagent teams. It was changed to build them on `multiagent_20261001`, with dynamic workflows on by default, instead of on `coordinator`. The skill was also updated on credentials: service account keys and Workload Identity Federation tokens can manage OpenTelemetry destinations.

For dataviz, APCA did not displace the older measure everywhere, because WCAG 2 ratios stay in use wherever AA conformance is a requirement. The palette validator scripts gained a function with this signature:

```
apca(text, background)
```

The dataviz update also has the skill say whether a label placed inside a colored chart fill should be white or near-black.